Amara's platform team already keeps a folder of style guides inside the sandbox their agents run in. She wants the agent told about that folder, without fetching anything from storage.

A `sandbox_path` resource in Managed Agents on Amazon Bedrock (beta) does this: it names a folder or file that the session's sandbox already holds. She lists it in `resources` when calling Create Session:

```json
{"type": "sandbox_path", "path": "/opt/style-guides", "description": "House style guides"}
```

Nothing is mounted, the path is not checked to exist, and the session's agent must have the `read` tool enabled.

In the session response, the entry is a `BetaManagedAgentsSandboxPathResource`. It returns the absolute `path`, `is_output`, `description` (what the path holds) and `instructions` (how the agent should use it), plus `id`, `created_at` and `updated_at`. `description` and `instructions` are null if unset, so Amara's `instructions` comes back null.